**A colleague claims that prompt caching falls outside HIPAA readiness on Claude Platform. Is that accurate?**

That claim is mistaken. Prompt caching, the feature that reuses a processed prompt prefix across requests, is eligible for HIPAA readiness. The applicable endpoint is `/v1/messages`, the Messages API endpoint, where you opt in to caching by adding `cache_control` at the top level of a request or on individual content blocks.

HIPAA eligibility is a separate status from zero data retention (ZDR). Prompt caching on `/v1/messages` is eligible for ZDR as well, and that ZDR eligibility comes with restrictions that apply to Covered Models.